Ingrid manages the workstations in a university robotics lab. She copies vetted Claude Code plugin catalogs into `/opt/approved/` on each machine and wants students to use whatever sits in that folder, without updating the policy for every new subfolder.

A `pathPattern` entry in `strictKnownMarketplaces`, the managed settings allowlist of plugin marketplace sources, covers this. It is a regular expression that Claude Code matches against the `path` of `file` and `directory` sources, the two kinds of marketplace read from a local path:

```json
{
  "strictKnownMarketplaces": [
    { "source": "pathPattern", "pathPattern": "^/opt/approved/" }
  ]
}
```

The leading `^` pins the directory prefix. A pattern matches anywhere in the path, so without `^` the entry would also accept a path that contains `/opt/approved/` somewhere in the middle.